**What developing an Inference hooks integration covers**

Developing an Inference hooks integration is the work of building the AI security server, the service that returns an allow or deny verdict on content before Claude processes it. Inference hooks are limited to Claude Enterprise organizations. The work has three parts: the request and verdict schemas, signature verification for the signed requests that arrive, and the operational semantics. Hosting rules also apply. The server needs an `https://` URL on port 443, on a publicly routable host, reachable without redirects, and Anthropic's network policy blocks reverse-tunnel hosts such as ngrok.